A travel-booking assistant marks its long system prompt for reuse, yet request after request shows nothing being reused: `response.usage.cache_read_input_tokens`, the count of tokens served from cache, stays at zero. The prompt looks the same each time to the developer reading the TypeScript code.

In Claude API prompt caching, this symptom points to a silent invalidator, something that changes the prompt prefix without raising an error. Caching is a prefix match, so any byte change invalidates everything after it. The suspects are `Date.now()` or a UUID in the system prompt, non-deterministic key ordering, and a tool set that varies between requests.

Here the culprit is one line:

```typescript
system: `You are a booking assistant. Time: ${Date.now()}`,
```

Removing the timestamp from the system prompt makes this text identical across calls. The developer then repeats a request and checks that the read count rises above zero.